Last week Elena, who runs a two-lawyer practice, stopped partway through setting up her litigation tool. Today she has time to finish and wonders whether she must answer everything again from the beginning.

She does not have to. Running `/litigation-legal:cold-start-interview` again starts the setup skill of the litigation-legal plugin, from the GitHub repository anthropics/claude-for-legal. When that skill finds a paused configuration, the partial file written when a user pauses, it tells Claude to greet her with: "Welcome back. You paused at [section]. Your earlier answers are saved. Pick up where we left off, or start over?" The greeting names the section where she stopped and leaves the choice between resuming and restarting to her. The skill also instructs Claude not to re-ask questions that she has already answered.